**`GONOSUMDB` or `GOPRIVATE`: how do I choose for a module hosted somewhere obscure?**

Check whether `proxy.golang.org` has the version cached. This applies to a `limited` Claude Managed Agents (beta) sandbox and a module host outside Anthropic's well-known public list.

If the version is cached, only the checksum lookup fails, and the agent needs just this:

```bash
go env -w GONOSUMDB=go.example.com
```

If it isn't, add the module's host to `allowed_hosts`, along with any other host that stores the code, and have the agent run this in each session before fetching:

```bash
go env -w GOPRIVATE=go.example.com
```

Either setting stops Go from verifying the module against `sum.golang.org`, so reserve them for hosts you trust.